Replacing `person_` with `project_` in each of seven tool names yields a second, matching set of seven. For instance, `person_find_steps` has the counterpart `project_find_steps`. The full project set is `project_add`, `project_change`, `project_count`, `project_find`, `project_find_steps`, `project_tags` and `project_views`. Both parallel groups are part of the Cloze MCP Server, the Claude Marketplace offering for Cloze Relationship Management.